A first-year teacher opens a new conversation and types that she needs help reaching both her struggling readers and her strongest ones. She has attached nothing, linked nothing and discussed no lesson so far.

In the English language arts (ELA) reference of Anthropic's `k12-lesson-differentiation` skill, this is Scenario C: no source lesson is present. The skill adapts an existing lesson into tiers, and here it tells Claude to ask before proceeding. The wording it supplies is:

> "Happy to differentiate. Do you have a specific lesson in mind? You can paste it, share a file, or tell me the grade + strand (reading, writing, or both) + standard and I'll work from that."

She has three ways forward: paste a lesson, share a file, or state the grade, strand and standard.